**What fields should I expect in a successful response from the Claude API's Stop Work endpoint?**

The example 200 response of this beta endpoint, which stops a work item in a self-hosted environment, looks like this (most values are placeholders):

```json
{
  "id": "id",
  "acknowledged_at": "acknowledged_at",
  "created_at": "created_at",
  "data": {
    "id": "id",
    "type": "session"
  },
  "environment_id": "environment_id",
  "latest_heartbeat_at": "latest_heartbeat_at",
  "metadata": {
    "foo": "string"
  },
  "secret": "secret",
  "started_at": "started_at",
  "state": "queued",
  "stop_requested_at": "stop_requested_at",
  "stopped_at": "stopped_at",
  "type": "work"
}
```

The top-level `type` is `"work"`, while the nested `data` object has its own `id` and a `type` of `"session"`. The `state` shown, `"queued"`, is an example value. Six fields are timestamps: `created_at`, `acknowledged_at`, `started_at`, `latest_heartbeat_at`, `stop_requested_at` and `stopped_at`. The rest are `id`, `environment_id`, `metadata` and `secret`.